After the restart that completes server setup for workload authorization grants (beta) in self-hosted Claude Managed Agents, read the log of every server for three items: `cma-server listening`, `workload authorization grants are signed`, and your `mcp.allowed_hostnames` list. Hostname edits made only in the settings file can be overridden by a variable, even one set to an empty value. That variable is `CMA_MCP__ALLOWED_HOSTNAMES`, and it needs the same change as the file.